**Selecting content blocks by `type` on Claude Opus 5.6**

The `type` field of a content block identifies its kind, such as `text` or `thinking`. Code that reads Claude Opus 5.6 responses from the Messages API has to pick blocks by this field, because `thinking` blocks can come first. Positional access such as `content[0].text` breaks, as does a stream handler that assumes the first block is text. This Python SDK loop, given a `response` from `client.messages.create`, prints only the text:

```python
for block in response.content:
    if block.type == "text":
        print(block.text)
```